**ABA Formal Opinion 512 (2024) and Claude for Law School Clinics**

ABA Formal Opinion 512 (2024) is the ethical framework within which Anthropic's Claude for Law School Clinics plugin operates. The plugin's README summarizes the opinion as permitting lawyers to use generative AI, subject to five duties: ensure competence in the technology, maintain confidentiality, supervise outputs, communicate with clients about AI use where appropriate, and verify before relying.